A mechanical contractor uploads pictures of a rooftop and asks for the roof area so he can finish the price tonight. Nothing in the pictures shows scale.

The proposal-builder skill in Anthropic's Small Business plugin tells Claude never to derive a quantity from a photo unless something of known size is in frame. The skill's stated reason is that square footage estimated from a photo is "the single most common way a job goes underwater." The area has to come from somewhere else.

The skill also has Claude state what each photo contributed and what it left open, as in its example:

```
Photo 3 shows a Carrier 48TC rooftop unit, nameplate legible, visible rust at
the base pan. Age not determinable from the plate. Roof access appears to be
ladder-only — confirm, because a crane changes the number materially.
```